Plain `kubectl apply` is all that a laundromat app's small backend team uses, and their install of Claude's link to machine availability data is called `washer-link`. Reading upgrade steps labeled only Helm or Docker Compose, they can't tell which apply.

For an MCP tunnel in Claude Enterprise, installs managed with Argo CD or `kubectl apply`, Kustomize included, follow the Helm instructions wherever their tool has none of its own. Unless a step says otherwise, a few conventions hold. Helm commands assume a `values.yaml` file and the name `mcp-tunnel`. An install with another name uses that name in place of `mcp-tunnel` in each of its steps and commands, so this team substitutes `washer-link` throughout, including in linked procedures. Docker Compose commands, for teams that use them, run in the install's deployment directory.